**Tracking changes to user profiles on the Claude API platform**

An update to a user profile's Google-managed data controls is written to the compliance activity feed that Claude's Compliance API serves at `GET /v1/compliance/activities`, under the type `platform_user_profile_google_managed_data_controls_updated`. Deleting a user profile is written to the same feed under a different type, `platform_user_profile_deleted`. Someone reviewing removed profiles could request just those events:

```
GET /v1/compliance/activities?activity_types[]=platform_user_profile_deleted
```